**I'm new to this and thought Claude's Razorpay plugin had only one refund tool. Is there more than that?**

There are four. The Razorpay plugin for Claude lists `fetch_refund`, `fetch_all_refunds`, `fetch_multiple_refunds_for_payment` and `fetch_specific_refund_for_payment`. The first two names mention refunds alone, in singular and "all" forms. The other two end in `_for_payment`, one naming multiple refunds and one naming a specific refund. All four names begin with `fetch_`, like every other tool on the Razorpay listing in the Claude marketplace. Refunds are among the records the listing says merchants can query through natural conversation, alongside payments, orders and settlements.